**Q: We signed off on an eval plan days ago. How do I know the runner will execute that plan and not something slightly different?**

Make the runner show its work before it starts. In eval hill-climbing on a Claude app (the loop of change, rerun a fixed eval, repeat), this is the resolved-scope gate. Ahead of each round's full pass, the runner prints what it actually resolved: case count × reps × model × estimated cost, where reps are the repeated runs per case. You compare that printout with the approved plan. If the dry run resolves a different number of cases than the plan calls for, the pass stops there. A mismatched case count is a halt condition, and logging a warning and carrying on doesn't satisfy the gate.